**Q: What steps go in the Claude Security scheduled-scan job, and what can I tune?**

The sample workflow has two steps, a checkout to keep as it is and then the action:

```yaml
      - uses: actions/checkout@v5
        with:
          fetch-depth: 0
          persist-credentials: false

      - uses: anthropics/claude-plugins-official/plugins/claude-security
        with:
          anthropic_api_key: ${{ secrets.ANTHROPIC_API_KEY }}
          model: opus
```

The action authenticates with `anthropic_api_key`, and the sample sets `model: opus`. Three optional inputs appear commented out. `scan_effort` takes `low`, `medium` (the default) or `high`. `scheduled_fail_on: never` keeps findings from failing the job. `allowed_bots: github-merge-queue[bot]` names an app, here a merge queue, for the case where GitHub runs the schedule as that app.